The short text that `/help` shows for a Claude Code slash command is, by default, the first line of the command's prompt. An author who wants different wording can supply a string in the YAML frontmatter at the top of the command file, for example `description: Review code for security issues`. Under 60 characters, clear and actionable is the best practice given by the command-development skill in Anthropic's plugin-dev plugin. The field that holds this text is `description`.